A veterinary practice asks Marcus to show upcoming Zoom appointments on a staff dashboard, with details on who is attending, and he wonders whether he can also create appointments through the same group of calls.

The Zoom Scheduler API files these under the scheduled events tag. The Scheduler reference in the Zoom plugin, a partner-built Claude plugin in anthropics/knowledge-work-plugins, lists five operations:

```
GET    /scheduler/events                                   list_scheduled_events
GET    /scheduler/events/{eventId}                         get_scheduled_events
PATCH  /scheduler/events/{eventId}                         patch_scheduled_events
DELETE /scheduler/events/{eventId}                         delete_scheduled_events
GET    /scheduler/events/{eventId}/attendees/{attendeeId}  get_scheduled_event_attendee
```

Marcus can list events, read, patch or delete one by its `{eventId}`, and fetch an attendee with both `{eventId}` and `{attendeeId}`. On his second question, the plugin's inventory lists no POST operation for scheduled events, so it shows no create call under this tag.